**Runbook: an hourly sync of Compliance API local sessions**

Scope: a scheduled job at a Claude Enterprise organization that copies metadata for local sessions (Claude conversations that run on users' machines) from `GET /v1/compliance/apps/sessions/local`.

1. **Select by last activity.** Set `updated_at.gte` to the time of the previous pass. The filter matches sessions whose last inference call falls at or after that moment, so a conversation that began last week and continued this hour is included. A `created_at` filter looks at first activity instead. Both kinds can be sent together, and doing so changes neither the sort order nor the paging.

2. **Choose a page size.** `limit` defaults to 100 sessions per response and cannot exceed 500. Sessions arrive newest first by `created_at`, even when the job filters on `updated_at.gte`, and the server breaks ties in a fixed order.

3. **Follow the cursor.** Copy `next_page` from each response into the `page` query parameter of the following request. A `null` value ends the walk. Do not look for `has_more`, which this response lacks, and do not try to step backward, because paging is forward only.

4. **Watch the clock.** A walk should finish within 24 hours of its first request. The API still accepts an older cursor, but it re-evaluates that cursor against the current retention boundary. Sessions whose oldest retained activity is about to age out can then be skipped.

5. **Treat fresh gaps with patience.** New sessions and messages become visible after a short processing delay, typically within minutes. A session that is absent right after it starts may still have been captured.

6. **Read the failures.** A 503 means listings or captured content are temporarily unavailable. A 404 with `Local sessions are not available.` means the parent organization does not have local sessions available.